**Q: We're picking a language for a Claude agent and Rust is the team favorite. Will the SDK run the tool-calling loop for us?**

It won't. The Rust SDK has no tool runner, the beta helper that automatically executes tools when Claude calls them, handles the request/response cycle and manages conversation state. In Rust you write the manual tool-use loop, handling tool calls, tool results and the conversation yourself.

If having the loop automated matters to the decision, the tool runner is available in the Python, TypeScript, C#, Go, Java, PHP and Ruby SDKs. The manual loop is also the recommended route in any language when you need human-in-the-loop approval, custom logging or conditional execution, so an agent with those needs would use it regardless.